`server.telemetry.prometheus.scraper.namespace` in `cma-server-values.yaml` names the namespace that Prometheus runs in. Set it if Prometheus scrapes port 9464 when you enable the egress gateway in the self-hosted Claude Managed Agents server Helm chart, because that upgrade adds a network policy over the servers' pods that closes this metrics port. The same policy admits every source on port 8400, the API's port. Network policies add up, so any limit of your own on 8400 stops working.